**`Can't open — this session is running in`**

`Can't open — this session is running in` is a Claude Code message meaning that another process on the same machine has a stopped background session's saved conversation open. That process might be a `claude -p` run or a terminal where you resumed the conversation. While it holds the conversation, neither agent view (research preview) nor `claude attach` opens the session. You can continue the conversation where it's already running. Otherwise, exit the other process or let it finish, and then open the session again.